**Q: Converting the Claude API Java quickstart from Gradle to Maven. What replaces the toolchain block?**

A property does that job. Both build files in the quickstart target Java 25, and each expresses it in its own way. Gradle's `build.gradle.kts` uses a toolchain:

```kotlin
java {
    toolchain {
        languageVersion = JavaLanguageVersion.of(25)
    }
}
```

Maven's `pom.xml` sets `maven.compiler.release` to 25, and it also sets `project.build.sourceEncoding` to `UTF-8`:

```xml
<properties>
  <maven.compiler.release>25</maven.compiler.release>
  <project.build.sourceEncoding>UTF-8</project.build.sourceEncoding>
</properties>
```

The JDK requirement stays the same after the switch. The quickstart for the Anthropic Java SDK calls for JDK 25 or later with either tool, and Maven must be on your `PATH`.